Splitting one application's traffic across two workspaces on the Claude API also splits its cached prompts. Requests running in the first workspace do not share a cache with requests running in the second, even though both belong to the same Claude Platform organization. This separation is not universal across cloud platforms, where it holds on some and not all. The mechanism behind it is workspace-level isolation of prompt caches.